**Q: I assumed schema-matching JSON was an Opus-only thing on Claude Platform. My app uses Haiku for tagging and Sonnet for everything else. Am I out of luck?**

The feature is not limited to Opus. Structured outputs, which make the response follow a JSON schema sent with the request, are supported on four Claude Sonnet models and two Claude Haiku models.

For Sonnet, the supported IDs are `claude-sonnet-5-6`, `claude-sonnet-5-5`, `claude-sonnet-5` and `claude-sonnet-4-6`. For Haiku, they are `claude-haiku-5-5` and `claude-haiku-4-5-20251001`.

Check the IDs your app uses against these six. If your tagging step runs on `claude-haiku-5-5`, for example, a Python SDK call to `client.messages.parse()` with `model="claude-haiku-5-5"` and a Pydantic class in `output_format` is a supported structured outputs request.